To look after a Claude Console organization's workspaces, its members and invites, or the Developer API keys its programs use to call Claude, an automation can authenticate with a Console Admin API key. It should expect a limit: inviting members and other sensitive actions need a token with the `org:admin` scope by default. The interface that covers all of this management is the Admin API.